**The validation loop in Agent Skills**

The validation loop is a common feedback pattern for Agent Skills on Claude Platform, the instruction packages built around a `SKILL.md` file that Claude reads when relevant. It has three parts: run validator → fix errors → repeat. A validator is whatever checks the work, either a script or a reference document. Writing this loop into a Skill's instructions has two benefits: output quality improves greatly, and errors are caught early.